**Q: I've always figured `claude plugin update` refreshes a plugin everywhere it's installed. I ran it once on a current Claude Code, yet one block in `claude plugin list` still says version `unknown`. Why?**

A single run of `claude plugin update` changes only one scope's block, so the remaining blocks for that plugin keep their old values. At project or local scope, you also need to run it from the folder of each project that uses the plugin.

Find the `Scope:` value in the block that still shows `unknown` and pass it to the update. For a project-scope block of a plugin listed as `formatter@my-marketplace`, run this from that project's folder:

```shell
claude plugin update formatter@my-marketplace --scope project
```

Then check the block again with `claude plugin list`.